Which landing pages receive sessions from organic search and from AI assistants? Google Analytics 4 (GA4) sessions, engagement and key events for that traffic can be reported by landing page from Claude. Bing Webmaster Tools contributes Bing search performance, while Semrush, Ahrefs and SE Ranking are among the tools behind keyword rankings and backlinks. All of this is what the Claude marketplace listing claims for the plugin named Windsor.ai for Organic Traffic.